`agent_id`, used as a grouping field in the Usage and Cost Analytics API, splits Claude Managed Agents (beta) session usage by agent. The same API accepts `session_id` when the breakdown should be per session. The Claude Console offers a point-and-click route to token usage by agent as well: open the **Usage** page and set **Group by** to **Agent**.